# Decision guide for MCP tool authors on the 2026-07-28 revision

The 2026-07-28 revision of the Model Context Protocol (MCP) specification changed several options for people who define tools. Each need below points to the feature that serves it.

**You need a richer schema for arguments or results.** Use the JSON Schema keywords that describe the data. SEP-2106 loosened `inputSchema` and `outputSchema` so that any JSON Schema 2020-12 keyword is allowed. The freedom has limits, because the same proposal added requirements for resolving `$ref` and resource bounds for composition keywords.

**Your structured output is a list, a number or a string.** Return it in `structuredContent`, which the revision opened to any JSON value.

**You want a tool parameter to travel as an HTTP header.** Use `x-mcp-header`, added by SEP-2243 to support custom headers that come from tool parameters. It is separate from the standard headers `Mcp-Method` and `Mcp-Name`, which the same proposal made required on Streamable HTTP POST requests.

**You want clients to cache your tool list well.** Return tools in the same order every time. Servers SHOULD make the order of `tools/list` deterministic, both for client-side caching and for better LLM prompt cache hit rates. Sorting by name is one simple way to get a stable order.

**You need behavior that the core protocol lacks.** Look to extensions, which are optional additions beyond the core. Both `ClientCapabilities` and `ServerCapabilities` gained an `extensions` field to support them. Tasks are one example, since the revision moved them into the official extension `io.modelcontextprotocol/tasks`.